**The first call worked, but the dashboard is empty**

A developer prototyping a customer-review digest for a hotel chain sends his first request to Claude through Google Cloud and gets a reply. He switches straight to the Usage page in the Claude Console to see the call recorded. The page shows no data, and he starts to suspect that the setup is broken.

This is an expected possibility with Claude Models on Google Cloud (Anthropic managed), the Claude API that Anthropic runs and that is reached through a Google Cloud project. Usage data can take a few minutes to appear in the Claude Console, so the Usage page may be empty just after a first API call.

His next move is to wait a few minutes and look at the Usage page again. He reaches the Console by clicking **Open Claude Console** on the Claude page in the Google Cloud console.